Making a Claude Tag Slack workspace inherit a setting that it currently stores is done by sending that setting as null, which clears it; omitting the setting would leave it as it is. A single refused value means none of the request's settings are saved. These partial-update rules belong to the Claude API's beta organization endpoint `POST /v1/organizations/claude_tag/slack_workspaces/{id}`, named Update Slack Workspace.